**Lab exercise: your first compaction call in Python**

*Goal:* use on-demand compaction, a beta feature of the Claude API, to turn a short conversation into a summary, with the Python SDK and Claude Opus 5.6.

*Step 1.* Run this script.

```python
import anthropic
from anthropic.types.beta import BetaMessageParam

client = anthropic.Anthropic()

history: list[BetaMessageParam] = [
    {"role": "user", "content": "Help me plan a vegetable garden for a shady yard."},
    {"role": "assistant", "content": "Begin with lettuce, spinach, and peas."},
    {"role": "user", "content": "Which of those should I plant first?"},
]

response = client.beta.messages.create(
    model="claude-opus-5-6",
    max_tokens=16000,
    betas=["compact-2026-09-04"],
    messages=history,
    compaction={"type": "summarize"},
)
print(f"Stop reason: {response.stop_reason}")
```

*Step 2.* Find the two arguments that request the summary. They are `compaction={"type": "summarize"}` and the beta name in `betas`. The call goes through `client.beta.messages.create`, and `messages` holds the conversation as it currently stands.

*Step 3.* Consider why `max_tokens` is 16000 for such a short history. The value caps the whole call, any thinking included, so it must leave room for a long summary.

*Step 4.* Notice what the script omits. This conversation has no system prompt and no tools. If yours has them, send the same ones on the compaction request, because the summarization call runs with the request's model, system prompt, tools and thinking settings.

*Step 5.* Look for the token counts in the response. They are reported in `usage.iterations`, in an entry of type `"compaction"`. Anthropic's own example, a recipe-app conversation, shows 144 input tokens and 276 output tokens there and 0 for both top-level counts.